# How to secure a Zoom OAuth implementation

For developers asking how to secure a Zoom app, the zoom-oauth skill in the partner-built Zoom plugin for Claude points to three measures: PKCE for public client security, the state parameter for CSRF protection, and token encryption at rest. The steps below place those measures in an authorization flow and add the skill's timing rule for authorization codes.

1. **Decide whether the app is a public client.** A public client is one that cannot keep secrets. The skill puts mobile apps and single-page apps (SPAs) in this group and says they are required to use PKCE (Proof Key for Code Exchange). PKCE prevents interception of the authorization code.

2. **Create a state value before redirecting.** Generate a random value for the state parameter and store it in the session before sending the user to Zoom.

3. **Check the state on the callback.** When the user comes back to the app, verify the returned state against the stored one. This check is how the state parameter prevents CSRF (cross-site request forgery).

4. **Exchange the authorization code at once.** The skill states that Zoom authorization codes expire in 5 minutes. Trade the code for a token immediately, and do not cache it.

5. **Encrypt the tokens you store.** The skill says never to keep tokens in plain text, and it sets AES-256 as the minimum encryption.

The skill links to separate guides for each measure: `concepts/pkce.md`, `concepts/state-parameter.md`, and the token encryption part of `examples/user-oauth-mysql.md`.